A content editor at a cycling magazine tracks the site's traffic in Savri, a web analytics platform. On Monday mornings he wants to ask in a chat window which articles drew readers and where they came from, and sometimes to set up a new conversion to track.

The Savri Claude Connector covers both jobs. It exposes 15 tools to Claude. On the reading side, they reach the user's Savri traffic data: visitors, pageviews, top pages, referrers, countries, goals and funnels. On the writing side, they let Claude create or delete conversion goals and funnels directly from chat. The editor can therefore ask for top pages and referrers, and then request a new conversion goal in the same conversation. Claude only accesses sites he already has access to in Savri, with read and write scopes granted separately at consent time.